Hannah administers GitHub for an engineering firm whose Claude models are deployed in Azure. A development team wants Claude working on its pull requests through that deployment, and they have asked her which Azure values to store in their repository.

The Claude Code GitHub Action reaches those models through Microsoft Foundry. It relies on a Microsoft Entra application with a federated credential that trusts tokens GitHub issues to the repository. Three repository secrets identify that setup:

| Secret | Value |
| - | - |
| `AZURE_CLIENT_ID` | The Entra application's client ID |
| `AZURE_TENANT_ID` | The Microsoft Entra tenant ID |
| `AZURE_SUBSCRIPTION_ID` | The Azure subscription ID |

Hannah adds all three to the repository where the action runs. A user-assigned managed identity works in place of the application, and it also has a client ID. If a run fails to authenticate, she checks that the secret names in the workflow match the ones she added.